Anthropic's webinar "How finance teams use Claude Cowork" covers what rolling out Claude Cowork in a finance organization involves, in addition to showing the product at work. Anthropic says the session offers practical answers on data handling, controls and audit trail. It also takes up the rollout questions that a company's IT team and Controller are going to raise. The webinar can be watched on demand.